**Anthropic Python SDK 0.14.0: Bedrock SDK included**

Version 0.14.0 of the Anthropic Python SDK (anthropic-sdk-python) was released on 2024-01-31. Its one listed feature was the inclusion of the Bedrock SDK, which brought the code for Amazon Bedrock into the package itself. Later releases built on it: version 0.18.0 (2024-03-04) added the Messages API for Bedrock, and version 0.25.0 (2024-04-09) added `copy` and `with_options` to the Bedrock client.